**Who refreshes tokens for a sandboxed agent**

Refreshing is the back end's job when a sandboxed agent calls Claude on behalf of one Linked billing customer. The division of labor under Claude Platform OAuth (a Beta Service) has two parts: the back end obtains each new pair of tokens, and it then delivers the new OAuth access token to the sandbox. Section 4.1(b) of the Linked Billing Beta Terms from Anthropic is required reading before you adopt this design. What the agent receives is limited to that customer's access token, and the credential always withheld from the sandbox is the customer's refresh token.